A procurement manager at an agricultural equipment maker has been asked by the software group whether the company's subscription includes a way to see how much code the AI assistant helps ship. He needs to know which customers qualify.

The feature is contribution metrics in Claude Code, which tracks pull requests (proposed code changes) and code committed with Claude's help. At its launch on January 29, 2026, Anthropic made it available in beta for Claude Team and Enterprise customers.

His check is which plan the company holds. If it is Claude Team or Claude Enterprise, it falls within the group Anthropic named at launch, and the software group can enable the metrics by connecting GitHub. He should also tell them that the feature was released as a beta.